Deployment files in `deployments/` tie an `ant apply` project (`ant` CLI 1.30.0 or later) together. The frontmatter names the Claude API agent, environment, and memory store by path, and a `schedule` of `type: cron` takes an `expression` and a `timezone`. The prose becomes the message that starts each session.

```markdown
---
name: Nightly review
agent: ../agents/reviewer.md
environment_id: ../environments/cloud.yaml
resources:
  - path: ../memory_stores/review-notes.yaml
    access: read_write
schedule:
  type: cron
  expression: "0 3 * * *"
  timezone: America/Los_Angeles
---

Review any open pull requests. Start with the oldest.
```